**How to control the Claude desktop app for Chat and Cowork unified**

In the new unified Claude experience on Enterprise plans (Chat and Cowork unified in admin settings), members can link their computers through the Claude desktop app so that Claude can work with local folders, local MCP servers, and applications. These steps show where the controls on that access are found.

1. **Leave identity as it is.** The unified experience adds no sign-in of its own. Members sign in to Claude as members of your organization, and your SSO (SAML/OIDC), SCIM provisioning, and tenant restrictions apply without changes.

2. **For managed computers, set the device policy in your device management (MDM) tool.** The device policy for the Claude desktop app limits which folders can be connected and disables local MCP servers and extensions that users add. It can also require sign-in to your organization and turn off computer use, the beta feature that lets Claude use a user's computer through Claude Desktop.

3. **Without MDM, have an owner use Organization settings.** On the Enterprise plan, owners can control auto-updates, workspace folders, local MCP servers, and desktop extensions from there, and they can block other accounts.

4. **Match each control to its location.** Folders, local MCP servers, and extensions can be addressed through either route. Suppose an organization has no MDM tool and wants to manage when the desktop app updates and which extensions members run: an owner handles both in Organization settings. If the organization does manage its laptops through MDM and wants computer use switched off on them, the device policy can do that.